To see what is open in GoHighLevel, a user can ask Claude for their pipeline, deals, opportunities or stages. With MakeBox's Sales Pipeline for GoHighLevel plugin, the answer takes the form of a board that lays out the stages, the deals, their values and the days each deal has spent in its stage. The skill that produces this view is `show-pipeline-board`.